**Experienced dev here, reading through Anthropic's agent-sdk-workshop. What actually differs between `build_options()` and `_build_options()`?**

They differ in what they read. The guided demo's `build_options()`, in `01-guided-demo/agent.py`, checks three booleans and sets the SDK options directly from them. The breakouts' `_build_options()`, in `02-breakouts/_shared/agent_base.py`, reads the lists you wrote and translates them into SDK options. In the `00-warmup` breakout, `TOOL_CATEGORIES` and `SUBAGENTS` are lists of that kind. So one function goes from flags straight to options, while the other adds a translation step between your selections and the options. The output does not differ in form, since both functions end up building the same `ClaudeAgentOptions` shape.